Stefan's hotel group ran a two-week trial of throwaway conversations in Claude and decided not to continue. As the administrator, he wants to know what happens to a receptionist who is in the middle of one when he reverses the setting, and whether it gets saved as an ordinary conversation.

The trial used incognito chats in Claude Desktop on third-party platforms (3P), version 20.10192.0 or later, which stay out of the user's history and search. Stefan ends it by turning `incognitoChatsEnabled` off again.

From then on, users can't start new incognito chats. The ones that are already open continue, so the receptionist isn't cut off. The app still deletes them, for example when it quits or restarts or when the user signs out, and deleted chats can't be recovered. Stefan tells staff to copy out anything useful before closing the app.